"Sign in with Claude" is the label on Anthropic's sample of the Claude sign-in button, but it is one choice among several. "Sign up with Claude", "Log in with Claude" and "Continue with Claude" are listed phrases for the same button, and a developer may pick any of them. The button lets an application offer signing in with Claude through Claude Platform OAuth, which is in beta, can change, and might not be suitable for production use.